**After I added `TimeBucketWidth` in my Go client, each project started repeating with an identical tag value. Did I break something?**

Nothing is broken. `TimeBucketWidth` is the Go and C# name for `time_bucket_width` (`timeBucketWidth` in Java and PHP), and setting it makes the beta Usage and Cost Analytics API give each period a separate row. The same project ID and tag value then appear again for each period.

Grouping by another dimension has a similar effect: every combination gets its own row. So when the ID and the tag value both match across rows, look at the period or the extra dimension, which is what tells those rows apart.